**The member tools have defined parameters, so whatever reaches my executor has been vetted server-side, right? I'm using `browser_toolset_20260801`.**

It hasn't. For Claude's browser use tool, each member's input bounds and output conventions are stated to Claude, and the Claude API doesn't enforce them. Your executor, the code that runs the calls, has to validate inputs, including checking coordinates against your viewport, and apply the output conventions itself.

URLs work the same way. The API doesn't filter what Claude opens, so it can't reject an address on your behalf. Refusing `javascript:`, `file:`, `data:`, `chrome:`, and every other scheme besides `http` and `https` is a job for your `navigate` handler, which should answer with an error result.